"Complete session log" is the label that a product manager wants on a new screen in a solar installer's internal tool, which shows how Claude worked through quote calculations in claude.ai chats. The developer has to check whether that label is honest.

It isn't. When a chat continues in a session in the cloud, Get chat messages in the Compliance API (Claude Enterprise) returns it as one chat, with Claude's work shown as `tool_use` and `tool_result` blocks. Three things are missing:

* Files that Claude does not give the user. No endpoint downloads them.
* A subagent's own tool calls. A subagent is a helper to which Claude delegates work; its other calls are in the remote session transcript.
* The network connections that the session attempts. No endpoint lists them.

A label such as "Chat record" fits, with those three gaps noted on the screen.